Amira, the AI reading tutor from Amira Learning, operates on private, secure AI systems, according to Chief AI Scientist Ran Liu in Anthropic's case study. Liu said the data students generate stays within Amira's secure infrastructure and is not accessible by external AI providers. Liu added, "When a student uses Amira, their data is never shared with or used to train any public AI models or third-party foundation models."